**I assumed the Claude API's key update call let me edit anything about an API key, like its workspace or expiry. What can I actually change?**

Two things. The Update API Key endpoint, `POST /v1/organizations/api_keys/{api_key_id}`, takes only `name` and `status` as body parameters. That makes it the tool for renaming a key or changing its status. Fields such as `scope` and `expires_at` show up in the example response but are not among the body parameters.

Both parameters are optional, so a request may carry one of them or both:

```bash
curl https://api.anthropic.com/v1/organizations/api_keys/$API_KEY_ID \
    -H 'Content-Type: application/json' \
    -H 'anthropic-version: 2026-10-21' \
    -H "Authorization: Bearer $ANTHROPIC_API_KEY" \
    -d '{"name": "Staging Key", "status": "inactive"}'
```